A tip comment is a short comment that Claude posts on a GitHub pull request when Claude Code Review starts no review. It says why nothing ran and what to do next. Tip comments are governed by the **Show tips on pull requests** setting, which is on by default, and turning the setting off stops them.